Scheduled deployments put a Claude Managed Agents agent on a cron schedule. Once the agent runs on that schedule, it starts sessions by itself. The feature fits work that repeats on a regular timetable, for example a summary that an agent should prepare every week. In that case the timing of each session comes from the cron schedule.